Passing a credential to the Anthropic CLI (`ant`) as a command-line argument (argv) has been deprecated since 2026-08-26, when version 1.27.0 came out. Alongside the deprecation, two standard-input flags arrived. For an API key the flag is `--api-key-stdin`, and for an auth token it is `--auth-token-stdin`.